Before promoting a teammate to administrator of the web interface, the founder of a résumé-feedback service lists that person's IAM permissions on Claude Platform on AWS. The list is short, with inference and file reads only, and he concludes the promotion changes little.

The IAM list misses part of the picture. In the Claude Console, a session covers the whole organization, and some pages bypass IAM action checks. A session with the Admin role can see request metadata on the **Logs** page. It can also change settings outside IAM, such as spend limits for the organization and for each workspace.

Entry to the Claude Console depends on the IAM action `AssumeConsole`, granted with `Resource: "*"`. The founder's real decision is whether this teammate may see and act on the whole organization, because `AssumeConsole` should go only to principals who may.